**Platform Zero Data Retention terms: three stop signs**

The **Platform Zero Data Retention terms** on Claude Platform come with three cases where you ask your Anthropic account team before going further:

* You accepted zero data retention (ZDR) terms earlier, or have only non-promptable offerings. These terms may be unnecessary for you.
* The terms aren't shown in the Verification Portal.
* The portal proposes linking your organization to another, a link that you can't reverse yourself.